Your own connector settings in claude.ai hold the action that tests OAuth sign-in for an MCP server reached through a Claude Enterprise MCP tunnel: connecting the connector. A connector is the entry that an Owner adds for the MCP server in **Organization settings > Connectors**. The test comes after that step and runs from your personal settings. Use a device that can reach the authorization endpoint, connect the connector, sign in and approve access. The connector should then show as connected.